**I manage several writers. Does Lex have a way to keep AI feedback consistent across a team, and can it check house style?**

Anthropic's case study on Lex, the AI-powered writing platform built with Claude, describes two relevant features. Customizable prompts let users create and share saved prompts, so that feedback stays consistent across teams or projects. Style and brevity checks use Claude to help refine prose by suggesting ways to streamline text and adhere to style guidelines. These sit alongside two other uses of Claude in Lex: tagging the AI in comments on highlighted text, and high-level feedback on a document.